**Q: Set `OTEL_TRACES_EXPORTER=otlp` for my Claude Agent SDK app. Metrics and logs reach the collector, but there are zero spans. What's missing?**

Check for the beta switch first. OpenTelemetry traces from the Claude Agent SDK are in beta and need two variables together, on top of the general telemetry switch:

```
CLAUDE_CODE_ENABLE_TELEMETRY=1
CLAUDE_CODE_ENHANCED_TELEMETRY_BETA=1
OTEL_TRACES_EXPORTER=otlp
```

Metrics and log events don't require `CLAUDE_CODE_ENHANCED_TELEMETRY_BETA`, so they can arrive while traces stay off. The traces signal contains spans for each interaction, model request, tool call, and hook. Hook spans have an extra condition: they require detailed beta tracing through `ENABLE_BETA_TRACING_DETAILED=1` and `BETA_TRACING_ENDPOINT`, a pair that also changes where your logs and traces go.